**How do I turn on a Claude beta feature from Java?**

*I keep seeing Claude API capabilities marked "beta". What does that label mean, and where do they live in the Anthropic Java SDK?*

A beta feature is one offered ahead of general release, so that early feedback can be collected and new functionality tested. Using one from the Anthropic Java SDK usually involves two steps.

First, go through the client's `beta()` method, as in `client.beta().messages()`. Most beta API features are reached this way. Second, enable the specific feature by adding its beta header with `.addBeta()` while you build the message parameters. For context editing, for instance, the builder call is `.addBeta(AnthropicBeta.CONTEXT_MANAGEMENT_2025_06_27)`. Anthropic's Features overview shows the availability of all of Claude's capabilities and tools.